The `wrap-up` skill in anthropics/launch-your-agent fixes the order of its output when closing out a Claude Managed Agent build:

1. A congratulation of one or two sentences.
2. The refreshed overview page, opened in the founder's browser.
3. "Here's what you built": a recap of primitives, followed by the run log.
4. "Here's what's next".
5. A hygiene sweep.
6. One short closing line.